**Q: As far as I know, installation settings are the master switch for a plugin. Isn't flipping them the fastest way to block it for Claude in Slack?**

They aren't dependable for that. A plugin in a Claude Tag Bundle can keep loading even when its installation settings make it `not_available` or limit it to a group of members.

Stopping it takes removal. Delete it from any list that your pipeline sends, then remove it from every Bundle that holds it through the Claude Tag API (beta, Claude Enterprise organizations only), using claude.ai for Bundles that the API can't change. Finally, remove it in claude.ai from other places where it's attached, such as all of Slack, a workspace, or a channel. A session that's already running might still keep the plugin.